**Q: I've locked down marketplaces in Claude Desktop with `userPluginMarketplacesEnabled`. That covers developers running Claude Code in their terminal as well, doesn't it?**

It doesn't. `userPluginMarketplacesEnabled` is a key for Claude Desktop on third-party (3P), and it doesn't apply to Claude Code in a terminal. To restrict plugin marketplaces for terminal use, set the marketplace restrictions in Claude Code's own managed settings.

Those settings can matter inside the desktop app too. If you deploy Claude Code managed settings to the device, restrict marketplaces there as well, because in the app's Code sessions those settings can take precedence over the restrictions that you set for Claude Desktop.